Rosa coordinates volunteers for a food bank. She happily lets AI draft the weekly newsletter but avoids it for the shift schedule, and she has never put the reason into words. She also remembers one surprisingly odd answer that she couldn't account for.

Both experiences are material for the reflection that closes the introductory lesson of Claude Academy's AI Capabilities and Limitations course. Working from the list of AI tasks she made in the lesson's exercise, Rosa considers two questions. The first asks which of her listed tasks felt "safe" to hand to AI, which felt risky, and whether she can articulate why yet. The second asks for one AI behavior she has noticed, good or bad, that she couldn't explain at the time.